Tool naming in the mcp-builder Node/TypeScript guide, from Anthropic's `anthropics/skills` repository, follows two rules for MCP (Model Context Protocol) servers on v1 of the SDK. Names are snake_case, clear and action-oriented, like `search_users`, `create_project` and `get_channel_info`. They also include the service context to avoid naming conflicts, so `slack_send_message` replaces `send_message`, `github_create_issue` replaces `create_issue`, and `asana_list_tasks` replaces `list_tasks`.